The night before a demo, a startup engineer watches his Linux app refuse to enter a video session. The only message is "Failed to join session", with no further detail.

The Zoom plugin's troubleshooting guide for the Zoom Video SDK on Linux, in the anthropics/knowledge-work-plugins repository, names four causes for that bare message. The JWT, the signed token the app presents to join, may be invalid. The session name may differ from the token's `tpc` claim. The SDK credentials may be wrong. Or the token may have expired. The guide's solution is to regenerate the JWT, making sure `tpc` matches the session name exactly.

If he instead sees "Authentication failed", the guide's advice is narrower: verify the `SDK_KEY` and `SDK_SECRET` values used when the JWT is generated.